**Q: My team's repo turns on a Claude Code plugin that I don't want on my laptop. I assume my personal `~/.claude/settings.json` beats whatever the repo says?**

It's the other way around. In Claude Code, project settings (the repository's `.claude/settings.json`) override your user settings in `~/.claude/settings.json`. A `false` in your user file loses to the project's `true`, so the plugin still loads, and its row shows `Disabled in ~/.claude/settings.json but still loads`.

The file to edit is `.claude/settings.local.json`. It has higher precedence than the project settings file, so setting the plugin id to `false` there opts you out of the project-enabled plugin on your own machine.